**Our AWS key variables have custom names, and we use presigned and streaming requests. How does that work with credential handling in the Claude Code sandbox?**

Two AWS-specific keys sit under `sandbox.credentials`, the Claude Code setting that denies or masks credential files and variables for sandboxed Bash commands.

`sandbox.credentials.awsPairs` addresses your naming: it links custom-named AWS key variables into one credential for re-signing. `sandbox.credentials.sigv4` addresses the request types: it chooses whether streaming, presigned or SigV4A AWS requests fail or pass through.

Scope is restricted for both. Set them in user settings at `~/.claude/settings.json` or in the managed settings your organization deploys, because project and local settings files can't hold these keys.